**We've uploaded lots of files and built a few skills and agents in our current Anthropic org. Will they show up once our new organization on Google Cloud (Anthropic managed) is active?**

They won't. Moving to Claude Models on Google Cloud (Anthropic managed) means cutting over to a new organization, and stored resources remain in the one where they live now. Four kinds are affected:

- Files
- Skills
- Batches
- Claude Managed Agents resources

Include these in your migration plan. Work out which workloads depend on which stored resources before you move them, because the new organization starts without any of them. The existing organization is independent of the new one and can keep serving traffic in parallel, so a workload that relies on those resources can stay there until you're ready to move it.